**I'm reviewing a bash script that calls the Claude API, and it has `2026-10-21` hard-coded in a header. Shouldn't that be today's date, generated when the script runs?**

No, leave it hard-coded. The string `2026-10-21` is the value of the `anthropic-version` header, and although it is written like a date, it identifies an API version. The header tells the Claude API which version a raw HTTP request uses, and it is required. The line in the script should read exactly:

```bash
-H "anthropic-version: 2026-10-21"
```

The same value applies to a basic Messages request, a streaming request and a request with tools. Choosing a model is a different matter, handled by the `model` field in the JSON body, for example `"model": "claude-opus-5-6"`.